A code-migration agent on Claude Sonnet 5 does the routine edits itself and consults an advisor for difficult design calls. Hoping to change how the advisor reasons, the developer keeps adjusting the request's thinking options, and sees no change on that side.

In the Claude API, when the advisor tool is listed in `tools`, the request's `thinking` setting applies only to the executor. Here the executor is Claude Sonnet 5, doing the edits. A configuration like this one governs Claude Sonnet 5's thinking and does not carry over to the advisor:

```json
{"thinking": {"type": "adaptive", "display": "summarized"}}
```

The developer should therefore choose `thinking` values by what the executor needs and accepts. Claude Sonnet 5 takes `"adaptive"` or `"disabled"`, and returns a 400 error for `"enabled"`.